Weekly request counts and first-reply wait times for a Slack channel can be charted with one message and no connected data source. Posting `@Claude chart the volume of requests in this channel by week, and how long each waited for a first reply.` sends the request to Claude Tag. It treats the channel's history as the data and posts the chart in that thread.